A batch that would cost $12 on Claude Opus 5.6, with one million tokens in and one million out, costs $24 on a model priced at $4 input and $20 output per million tokens. Among the Fable models on the Message Batches API, that price belongs to Claude Fable 5.2. Running the same token counts on Claude Fable 5.1 or Claude Fable 5 would total $30, since both are listed at $5 input and $25 output per million tokens.